**Briefing: spelling irregularities in Zoom Phone paths and operation IDs**

Developers working from the Zoom Phone inventory in the partner-built Zoom plugin (`phone.md`, in Anthropic's knowledge-work-plugins repository) will meet names that follow no single pattern. The methods and paths in that file are generated from the official Zoom API Hub `paths` object. An operation ID is the name attached to each method and path pair.

**Singular and plural.** Activation codes for common areas use two different paths. The generating call is POST `/phone/common_areas/activation_code`, and the listing call is GET `/phone/common_areas/activation_codes`. Their operation IDs are `Generateactivationcodesforcommonareas` and `listActivationCodes`.

**Two spellings of a call parameter.** Under the Dashboard tag, `listCallLogsMetrics` is GET `/phone/metrics/call_logs`. The two paths beneath it name their parameter differently:

```http
GET /phone/metrics/call_logs/{call_id}
GET /phone/metrics/call_logs/{callId}/qos
```

The first returns call details from the call log (`getCallLogMetricsDetails`), and the second returns call QoS (`getCallQoS`).

**Mixed capitals in settings.** A common area's settings are read with GET `/phone/common_areas/{commonAreaId}/settings`, named `getCommonAreaSettings`. On `/phone/common_areas/{commonAreaId}/settings/{settingType}`, the DELETE operation starts in lowercase (`deleteCommonAreaSetting`), while PATCH (`UpdateCommonAreaSetting`) and POST (`AddCommonAreaSetting`) start with a capital.

**Template and PIN.** The operation that applies a template to common areas is `ApplyTemplatetoCommonAreas`, with a lowercase "to". It is a POST to `/phone/common_areas/template_id/{templateId}`, where the literal segment `template_id` comes before the parameter `templateId`. The PIN code of a common area is updated by `UpdateCommonAreaPinCode`, a PATCH to `/phone/common_areas/{commonAreaId}/pin_code`.